**I'm a bench biologist who has barely touched AI. Does Anthropic have any training aimed at someone like me, and how much time would it eat?**

Claude Academy has a course called "AI Fluency for Scientists (beta)" that fits. It is meant for working scientists in the life sciences, whether bench, computational or clinical, and it requires no AI experience.

The course runs about as long as an afternoon: 40 lessons totaling 3 hours, with each lesson taking 2 to 7 minutes. Most lessons are hands-on exercises that you carry out in Claude. Be aware that the course is labeled beta and that it comes with no completion badge.